File and line, the interleaving that triggers the bug, and a suggested fix: a lead agent can get findings in that form, or a plain statement that there were none. The subagent producing them stays within the files it was given and looks for unsynchronized shared state, lock ordering, non-atomic read-modify-write and retries without idempotency. In Claude Managed Agents (beta) this is the concurrency-reviewer specialist. Its `system` prompt sets those rules, and its `description` (Python SDK) advertises the role:

```python
description="Read-only reviewer for race conditions, deadlocks, lost updates, and retry/idempotency bugs. Give it the changed file paths and the invariants that must hold; it reports findings with file:line evidence. Spawn several on the same change for independent reviews.",
```